`raw.headers` is a plain attribute on the `AsyncAPIResponse` that an async `.with_raw_response` call returns in the `anthropic` Python SDK 1.x, so it is read with no `await`. The same holds for `.status_code`, `.url`, `.request_id`, `.retries_taken`, `.http_response` and `.elapsed`. Methods that read the body are the ones that get awaited:

```python
raw = await client.messages.with_raw_response.create(...)
print(raw.headers["request-id"], await raw.text())
message = await raw.parse()
```